The head of sales at a sponsor-owned subscription business learns that each new customer takes 26 months to repay the cost of winning it, and asks whether the owners will see that as a problem. The unit-economics skill in the private-equity plugin of Anthropic's anthropics/financial-services repository sets benchmarks that answer her.

CAC payback, the months needed to recover customer acquisition cost, is best-in-class under 12 months, good under 18 months and concerning over 24 months. Her 26 months falls in the concerning range.

The skill also rates LTV:CAC, the ratio of a customer's lifetime value to its acquisition cost. That ratio is best-in-class above 5x, good above 3x and concerning below 2x. For payback a lower number is better, and for LTV:CAC a higher one is.